Two people at a property management company ask the same developer for different things. The operations head wants to know how much each team's workspace of chats and files uses Claude, and the controller wants to know what that use costs. The developer expects to get one view from the API and derive the other by hand.

No hand calculation is needed. In the Usage and Cost Analytics API, the usage endpoint and the cost endpoint both group and filter by project and by project tag. The same parameters work on each:

```
group_by[]=claude_project_id
group_by[]=tags.claude_project[cost_code]
claude_project_ids[]=claude_proj_...
tags[claude_project][cost_code][]=CC-4410
```

The company's own tag key and value replace `cost_code` and `CC-4410`. Filter keys and values travel in the URL, so they can appear in request logs. This reporting is a beta feature, under the header `analytics-usage-cost-2026-08-24`.